**Q: Opus, Sonnet, Haiku: which one for turning a dense scanned page into slides and handouts? I normally leave it on Sonnet.**

Switch to Claude Opus 5.5 for that job. The three Claude model families suit different work. Opus models are built for tasks that call for close reading and end in a finished file. Sonnet models are the everyday choice for drafting, planning and going back and forth on something like a lesson idea. Haiku models are the quick option when you want a fast answer or a simple rewrite. Your input is a dense page image and your output is a set of documents, which makes Opus 5.5 the fit.